**One request, one consult, yet two `message` iterations. Was something run twice?**

No, that is a normal shape for the beta advisor tool. The executor model starts the task, consults the advisor model, then continues with the advice, so `usage.iterations` can list three entries in order:

| `type` | `input_tokens` | `output_tokens` |
| --- | --- | --- |
| `message` | 412 | 89 |
| `advisor_message` (`"model": "claude-opus-5-6"`) | 823 | 1612 |
| `message` | 1348 | 442 |

The top-level `usage` fields add up the two `message` rows only. In this example `input_tokens` is 1760 (412 + 1348) and `output_tokens` is 531 (89 + 442). The advisor's row is excluded because it is billed at the advisor model's rates.